**Q: Screenshots make sense for checking a UI, but how does the Long-Horizon Coding Agent Demo verify backend tests, where there's nothing to look at?**

A: Anthropic's archived demo uses a different runner for each side of the app that the agent generates.

Frontend tests are Playwright tests run via `playwright-test.cjs`, which captures screenshots and console logs and saves them to `screenshots/`.

Backend tests run via `backend-verify.cjs`. That script shells out to `curl` or `aws` CLI commands, then writes two text files, a `-result.txt` and a `-console.txt`. Despite the directory's name, these files also go to `screenshots/`, so the evidence from both kinds of test collects in one place.